Can an identity provider whose issuer URL uses an internal hostname work with Workload Identity Federation for the Claude API? Yes, if its federation issuer gets verification keys in `inline` or `explicit_url` mode, because Anthropic then treats `issuer_url` as a string to compare. Any URL Anthropic actually retrieves, such as the JWKS endpoint given in `explicit_url` mode, still needs `https`, port 443, and a public DNS name resolving to public IPs rather than an IP literal.